The move-tasks skill in the Task Manager for GoHighLevel plugin, available in the Claude marketplace, changes the date, owner or text of GoHighLevel tasks. It can update one task or many. Its description gives two examples: moving everything overdue to Monday and handing over the tasks of a colleague. The old and new values are shown first, and the change is made after approval.